# Changing a tool runner's tools during a conversation (Anthropic Go SDK)

The tool runner in the Anthropic Go SDK runs the loop between Claude and your tools, starting from the tools in `runner.Params.Tools`. That field is the wrong place for later edits. On a message thread, where the runner keeps its conversation by default, it cannot change between turns. Without a thread, a change invalidates the prompt cache for the whole conversation.

Four methods change the model's tools and keep the cache. They leave `Params.Tools` untouched and describe the change to the model in a `role: "system"` message. All four need the `inline-tools-2026-09-15` beta, which you pass yourself because the runner does not add it.

```go
runner := client.Beta.Messages.NewToolRunner([]anthropic.BetaTool{readFileTool}, anthropic.BetaToolRunnerParams{
	BetaMessageNewParams: anthropic.BetaMessageNewParams{
		// ...
		Betas: []anthropic.AnthropicBeta{anthropic.AnthropicBetaInlineTools2026_09_15},
	},
})

for message, err := range runner.All(ctx) {
	// ...
	if db.JustConnected() {
		runner.AddTools(dbQueryTool)
	}
	if db.JustDisconnected() {
		runner.RemoveToolsByNames("db_query")
	}
	if wantsWebSearch(message) {
		runner.AddToolParams(anthropic.BetaToolUnionParam{
			OfWebSearchTool20250305: &anthropic.BetaWebSearchTool20250305Param{MaxUses: anthropic.Int(3)},
		})
	}
}
```

`AddTools` is for tools that the runner executes. The full definition goes out with the next request, but the runner uses the tool at once, replacing any earlier tool of that name. A call already present in the message you are handling runs the new version.

`AddToolParams` forwards a definition exactly as given and exists for server tools such as web search. A client tool added this way never runs: its calls receive the "not found" error result of an unknown tool, and a tool that the runner ran under that name stops running straight away.

`RemoveTools` and `RemoveToolsByNames` apply locally at once. Calls to the removed tool, even those in the message just handed to you, get "not found", although a call that has already started is not interrupted. The removal lasts until the tool is passed to `AddTools` again. Removing a server tool only informs the model.